**Recurring reports without retyping the prompt**

Someone who needs the same data pull each weekday, or a digest once a week, can save the prompt and have Claude run it at that cadence. Hourly, daily and on-demand runs are also available. Each run can draw on installed plugins, skills and connected tools, just as an ordinary task would. If the job depends on files stored on the person's computer, the Claude desktop app must be open for Claude to get to them. This feature is called scheduled tasks.